**Decision guide: should you enable Auto-pause in self-hosted Claude Managed Agents?**

Risk detection in self-hosted Claude Managed Agents reviews agents' recent sessions in checks and reports risks. Its optional **Auto-pause** setting lets it pause agents automatically. To enable the setting, open the **Risk detection** page in the console, click **More actions**, turn on **Auto-pause**, and confirm.

**What does a pause cost?** It has three effects on the paused agent. Every running session stops, new sessions are blocked, and the sandboxes of all its sessions end.

**Can you undo it?** Only in part. An administrator clicks **Resume** on the agent's page to let it run again, but the ended sandboxes don't return. Weigh how much an agent's work depends on its sandboxes before you confirm the setting.

**Is a resume permanent?** No. The next check can pause the same agent again. Before resuming, select the risk and then a session on the **Risk detection** page, and read the finding, the evidence, and the recommended fix.

**Does it affect removing the feature later?** Yes. Once risk detection is disabled on the server, by setting `serve: false` under `risk_detection` in the settings file, the console can't resume paused agents. Resume the ones you want running before you make that change.

Turn on **Auto-pause** when stopping an agent automatically is worth the loss of its sandboxes. Leave it off when you prefer to read the findings and choose the response yourself.